Claude's connector authentication infrastructure is shared across claude.ai, Claude Desktop, Claude mobile, Claude Code, and Cowork. A connector links Claude to a remote MCP (Model Context Protocol) server, and because these five products rely on the same authentication system, the requirements that Claude places on such a server hold in every one of them. Those requirements cover supported authentication types, client registration, discovery, callback URLs, and token refresh.